The office manager at a plumbing company enters job records into an old program installed on her PC. It has no way to connect to other software, so she retypes each entry by hand. She also has a slide deck that needs edits before a staff meeting.

Claude Cowork can take on both jobs once computer use is enabled. Computer use lets Cowork open and operate native applications on her machine. It can edit a PowerPoint, fill a form in a desktop tool, and click through software that has no API (a programmatic interface for other software to call). Claude Chat cannot operate desktop apps. She enables computer use, starts a Cowork task, and describes which records to enter and which slides to change, following Claude's actions in the sidebar and interrupting if something needs correcting.